Outbound Calling is a Zoom Phone API tag containing 24 operations, as listed in the Zoom plugin's Phone reference in Anthropic's knowledge-work-plugins repository. The total comes from the same six operations repeated at four levels: account, site, user and common area. Each level has its own path prefix.

```
/phone/outbound_calling/...                               # account
/phone/sites/{siteId}/outbound_calling/...                # site
/phone/users/{userId}/outbound_calling/...                # user
/phone/common_areas/{commonAreaId}/outbound_calling/...   # common area
```